Marcus runs developer tooling at an agency and wants to package his team's Claude Code extensions for reuse. He is unsure how the pieces fit together or how to build each one properly.

The official plugin-dev plugin for Claude Code addresses this with six skills, which are packages of workflows, reference materials and best practices. According to the skills reference in the claude-code-setup plugin, each has its own use:

- **skill-development**: creating new skills with proper structure
- **hook-development**: building hooks for automation
- **command-development**: creating slash commands
- **agent-development**: building specialized subagents
- **mcp-integration**: integrating MCP servers into plugins
- **plugin-structure**: understanding plugin architecture

Since Marcus first needs to understand the architecture, plugin-structure answers his opening question, and the other five cover the individual parts. Hooks are automatic actions such as auto-formatting, and MCP servers are external integrations. He gets the plugin through `/plugin install`.